In-Meeting Questions is a feature of Zoom AI Companion, the AI assistant that Zoom powers with Anthropic's Claude and other third-party models. It lets a user catch up on parts of a meeting they missed by asking AI Companion questions such as "What were the key points just discussed?" or "Was my name mentioned?" Anthropic's case study says the feature helps counter the fatigue and distraction of back-to-back meetings.